**What does stage 1 of the attack-surface-analysis skill leave behind when it finishes?**

Stage 1, Default Attack Surface Reduction, belongs to the attack-surface-analysis skill in Anthropic's Claude Security plugin for Claude Code. Its last step, "Write the handoff and give the report", tells Claude to write three things: `findings/`, which holds a reachability trace record for each candidate piece of code, along with `inventory.md` and `handoff.md`, the file meant for stage 2. All three follow the layout that the skill's `SKILL.md` gives, and they are written on local disk only. The stage's report is delivered differently: Claude is told to give it as its final message.